**If I've fetched an `anthropic_access` event from the feed, does that count as having verified it?**

Fetching and verifying are two separate steps. Reading the Compliance API Activity Feed gets you the `anthropic_access` events that Access Transparency creates when someone at Anthropic views your data. Looking up an event's reason in the reason codes tells you why the access happened. Neither of those checks the event itself.

For that, use the transparency log, which is the means of verifying Access Transparency events. The three tools answer different questions: the Activity Feed shows which accesses were recorded, the reason codes explain each one, and the transparency log lets you verify the events.